AUTHORITATIVE is the most trusted of the five source categories used by the discover-brand skill in Tribe AI's Brand Voice plugin. It covers official, approved brand documentation and carries a trust weight of 1.0. A document shows signs of belonging here when it is a published style guide or brand book, was authored or approved by the C-suite or marketing leadership, lives in an official "Brand" folder or Confluence space, has version numbers or approval dates, or is referenced by other documents as "the brand guide".